An Anthropic-hosted Claude Code cloud session clones your repository into the session's isolated virtual machine (VM). Anthropic stores the session transcript so that you can return to the session later. Code and session data are subject to the retention and usage policies for your account type, and prompts, code changes, and outputs follow the same data policies as local Claude Code usage.